**Access review: four requests to manage organization webhook endpoints**

An administrator is reviewing who can work with organization webhooks, a Claude API beta in which Anthropic sends organization events to URLs that you register. These are the findings.

**Request 1: a dashboard that displays registered endpoints.** It uses a service account key scoped to the organization, and the account has the `developer` organization role. Approved as is, because listing and getting endpoints needs `developer` or `admin`.

**Request 2: the same account should also delete stale endpoints.** It can't with `developer`. Creating, updating, and deleting endpoints, and replacing a signing secret, all need the `admin` role when the credential is a personal key, a service account key, or an `org:admin` token. An Admin API key can make every endpoint management request, so it is the other option.

**Request 3: an access token with the `org:admin` scope, scoped to a staging workspace.** Rejected. Staging isn't the organization's default workspace, and an `org:admin` token scoped to a non-default workspace can't make any of these requests, including reads. Any other `org:admin` token is limited by the role of the account behind it.

**Request 4: a sister organization that has only customer-owned storage.** Its admin gets `404` responses even with an Admin API key, because the feature isn't turned on there. Customer-owned storage alone doesn't grant it, so that admin needs to contact the Anthropic account team. An organization able to use customer-managed encryption keys would have access already, unless it had HIPAA readiness enabled, which is checked first and rules the feature out.